A language-learning app names its workloads with URIs like `spiffe://prod.example.com/ns/inference/sa/worker`. The developer who must grant the dialogue generator access to the Claude API wonders whether a URI needs special pattern syntax, and how to accept only tokens requested for Anthropic.

A Workload Identity Federation rule's `match` block answers both. `subject_prefix` checks the `sub` claim of the JWT-SVID (the workload's signed identity token), which is the SPIFFE ID. `audience` checks `aud`, the value that spiffe-helper was configured to request.

```json
"match": {
  "subject_prefix": "spiffe://prod.example.com/ns/inference/sa/worker",
  "audience": "https://api.anthropic.com"
}
```

Anthropic treats the SPIFFE ID as opaque text, so either an exact value or a prefix with a trailing `*` works. Patterns more complex than that belong in a Common Expression Language (CEL) `condition`.